**Routing Claude Code's Google Cloud traffic through our gateway**

*We use Claude Models on Google Cloud (Anthropic managed), and our platform team just stood up an LLM gateway. How do I send Claude Code's requests there instead of the normal endpoint?*

Set the environment variable `ANTHROPIC_GOOGLE_CLOUD_BASE_URL`. It overrides the endpoint URL that Claude Code uses for Claude Models on Google Cloud (Anthropic managed), and routing through an LLM gateway is one reason to use it.

```json
{
  "env": {
    "ANTHROPIC_GOOGLE_CLOUD_BASE_URL": "<gateway-url>"
  }
}
```

Take care not to grab `ANTHROPIC_VERTEX_BASE_URL`, which overrides the endpoint for Google Cloud's Agent Platform. Setting the base URL also affects another requirement: on Claude Code v2.1.307 or later, `ANTHROPIC_GOOGLE_CLOUD_WORKSPACE_ID` is no longer required once it is set. Earlier versions still need that workspace ID.